`core.getIDToken(audience)` is the JavaScript function that `actions/github-script` exposes for fetching a GitHub OIDC identity token. It offers the same capability as calling the runner's token-request URL with curl. In a GitHub Actions job that has `id-token: write` and uses Workload Identity Federation for the Claude API, this step requests the token and writes it to a file:

```yaml
- name: Fetch GitHub OIDC token
  uses: actions/github-script@v8
  with:
    script: |
      const fs = require('fs');
      const token = await core.getIDToken('https://api.anthropic.com');
      fs.writeFileSync('/tmp/gha-jwt', token);
```